Thinking blocks produced by Claude Fable 5.2 and Claude Mythos 5.2 are account-bound: they work only in the account that produced them or in an account linked to it. If any other account sends one, the API drops the block before the model receives it, and the request succeeds anyway. On the Claude API and Claude Models on Google Cloud (Google managed), adding the `thinking-binding-controls-2026-08-01` beta header makes the response list each dropped block in `input_transformations` with this reason:

```text
reason: "organization_binding_mismatch"
```